An estimator pauses a customer's quote request and is surprised that the note was stored without a confirmation prompt. In Claude for Manufacturing, an unmaintained reference plugin in anthropics/claude-plugins-official, writing to the private Open work page needs no approval gate, because it is the person's working record and not plant configuration. The gates inside each workflow are unchanged. A skill changes one block, or one entry in it, with:

```
python3 -I <this skill's folder>/../../shared/scripts/plant_setup.py put --block "<block>" --entry <reference or event id> --text-file <file holding the new text> [--company "<company>"] --by <skill>
```

Adding `--remove` drops the entry. Every other block and every other file is left byte for byte, so the estimator's dashboards and supplier tracker are untouched. The skill then saves the page in the same turn, following the `after_any_change` steps that `put` prints.